For `lapsed` activities, which record a Security posture attestation ending automatically, `status` holds the value that ended: `completed`, `accepted_risk`, or `control_failed`. The same value appears in `previous_status`. The Activity Feed of Anthropic's Compliance API can deliver the activity later than the change that caused it. Two limits apply. An attestation of a manual control never receives a `lapsed` activity, and some changes that could end an attestation do not receive one either.